**`oauth.scopes` in Claude Code**

`oauth.scopes` pins the scopes that Claude Code requests during the OAuth authorization flow for a Model Context Protocol (MCP) server. It is the supported way to hold a server to an approved subset when the upstream authorization server advertises more scopes than you want to grant. The value is one space-separated string, matching the `scope` parameter format in RFC 6749 §3.3. This setting takes precedence over both `authServerMetadataUrl` (a configured metadata URL) and the scopes discovered at `/.well-known`.

```json
{
  "mcpServers": {
    "slack": {
      "type": "http",
      "url": "https://mcp.slack.com/mcp",
      "oauth": {
        "scopes": "channels:read chat:write search:read"
      }
    }
  }
}
```